Test results for the ownership sentence, "You are the owner and long-term maintainer of this codebase, and its design is up to you.", come from small coding tasks that Anthropic ran on Claude Fable 5.2. With the sentence in the prompt, the model consolidated duplicated code in about 75 percent of runs. Without it, the rate stayed under 10 percent. The change had a cost, since output tokens went up by about 70 to 80 percent.